**Recognizing a tunnel in JSON**

A Claude API JSON object whose `type` is `"tunnel"` and that also holds `id`, `display_name`, `domain`, `created_at` and `archived_at` has the shape of an MCP tunnel. The last two fields hold timestamps such as `"2019-12-27T18:11:19.117Z"`. This is the example 200 response of Get Tunnel, `GET /v1/tunnels/{tunnel_id}`, from the Tunnels API (research preview, changeable with no deprecation period, called with `anthropic-beta: mcp-tunnels-2026-06-22`).

```json
{
  "id": "id",
  "archived_at": "2019-12-27T18:11:19.117Z",
  "created_at": "2019-12-27T18:11:19.117Z",
  "display_name": "display_name",
  "domain": "domain",
  "type": "tunnel"
}
```